A startup's sole developer learns that his interrupted scan cannot be resumed at all. He asks whether anything can be salvaged from the work already done.

The Claude Security plugin for Claude Code ends such cases with the part of its continue-scan recipe titled "No way on". It is reached when the stop notice said safeguards stopped an agent, or when Claude Code refuses the resumed call for a reason the recipe does not list. Claude explains in its own words why the scan cannot continue.

What he gets depends on the run directory, `runDir`. If it holds `votes.json`, earlier runs are recorded, so Claude follows the scan recipe's Delivery for that run directory and relays the render's line on the candidates that were left. Without `votes.json`, Claude names the report directory and says that it holds no report.